A platform engineer is building an internal admin page where her team can view, add, edit and remove the connectors registered in Zoom, and she needs the call behind each button. The Zoom Conference Room Connector (CRC) API covers these under its Api Connector tag, listed in the Zoom plugin's `crc.md` reference in Anthropic's knowledge-work-plugins repository. Each line shows the method, path and operation ID:

```
GET    /crc/api_connectors                 GetListAPIConnectors
POST   /crc/api_connectors                 CreateAPIConnector
GET    /crc/api_connectors/{connectorId}   GetAPIConnector
PATCH  /crc/api_connectors/{connectorId}   UpdateAPIConnector
DELETE /crc/api_connectors/{connectorId}   DeleteAPIConnector
```

On the collection path, GET lists API connectors and POST creates one. Once a `connectorId` is placed in the path, GET retrieves that connector, PATCH updates it and DELETE removes it. All five paths follow the base URL `https://api.zoom.us/v2`.